Claude Cowork is an Anthropic product built to extend the agentic capabilities of Claude Code to the chat interface that people were already using to talk to Claude. Anthropic gave its reason in the article "How people are using Claude Cowork": although some non-technical users took to Claude Code, for others the terminal remained a slightly intimidating place, which the company called a literal "black box."